**Q: I've mapped every Claude Tag error code I know to a handler. Is that list complete for good?**

Treat it as open-ended. The `error.details.error_code` field in the Claude Tag API (beta, available to Claude Enterprise organizations only) might gain values at any time. Keep your handlers for codes you recognize, such as `credential_already_exists` and `domain_already_exists`, and add a fallback for the rest. The fallback should accept the unknown `error_code` as a plain string, without failing on it, and decide what to do from the response's HTTP status. An unfamiliar code on a `429`, for instance, is handled like any other `429`: wait the seconds given in `retry-after`, then resend.